Cleaning up after a Zoom RTMS stream follows a fixed order in the Zoom plugin's RTMS lifecycle guide (anthropics/knowledge-work-plugins): acknowledge the webhook with HTTP 200, look up the stream by `rtms_stream_id`, close both WebSockets, and delete their entries from the maps that track signaling and media connections. The trigger is one of three stop webhooks, namely `meeting.rtms_stopped`, `webinar.rtms_stopped` or `session.rtms_stopped`. After the 200 response, the teardown is:

```javascript
const streamId = payload.rtms_stream_id;

// Close connections
signalingConnections.get(streamId)?.close();
mediaConnections.get(streamId)?.close();

// Cleanup
signalingConnections.delete(streamId);
mediaConnections.delete(streamId);
```